**Code review: a primary-stream handler for subagent tool calls (Python SDK, Claude Managed Agents beta)**

The handler under review reads the primary stream, meaning the session-level event stream of a multiagent session. It waits for `session.status_idle` before doing anything, then confirms the IDs it saved from each subagent's `session.thread_status_idle` event, records responses by `id`, and reports that no call was denied if the primary stream showed no denial. It sends each confirmation like this:

```python
client.beta.sessions.events.send(
    session.id,
    events=[
        {
            "type": "user.tool_confirmation",
            "tool_use_id": event_id,
            "result": "allow",
        }
    ],
)
```

**Comment 1: the wait is unnecessary.** Any `running` thread keeps the session from going `idle`, so `session.status_idle` can trail a subagent's call by a long time. For custom tools, act when the cross-posted `agent.custom_tool_use` event arrives.

**Comment 2: don't switch to confirming on the thread's idle event.** That event can precede the `agent.tool_use`, `agent.mcp_tool_use`, or `agent.custom_tool_use` events named in its `stop_reason.event_ids`, and a confirmation sent ahead of the call's event can get a 400. Respond to each call whose `evaluated_permission` is `ask` once that call's event is on the primary stream.

**Comment 3: `id` is the wrong key.** The confirmation can show on both the primary thread and the subagent's thread under different `id` values. Pair the copies by `type` plus `tool_use_id`, or by `type` plus `custom_tool_use_id` for `user.custom_tool_result`.

**Comment 4: the denial report is unreliable.** Under the `auto` permission policy, a server denial never reaches the primary thread. The event and its error tool result stay on the subagent's thread stream while the subagent continues, so the report has to read that stream.